**Q: Is Claude's thinking feature still experimental, and can I use it outside Anthropic's own API? Also, does it qualify for ZDR?**

Thinking, the feature that lets Claude reason through a problem before answering, has stable status. It is stable on each of these platforms:

- Claude API
- Amazon Bedrock
- Amazon Bedrock (bedrock-runtime)
- Claude Platform on AWS
- Claude Models on Google Cloud (Anthropic managed)
- Claude Models on Google Cloud (Google managed)
- Microsoft Foundry

So you can use it through AWS, Google Cloud, or Microsoft Foundry as well as directly through the Claude API. On your last question, thinking is eligible for ZDR (zero data retention), with the condition that restrictions apply to Covered Models.